`/setup-zoom-oauth`, the Zoom plugin's authentication skill for Claude, lists two related token errors among its common Zoom OAuth mistakes. One is forgetting refresh-token behavior and token lifecycle handling. The other is more specific: "Reusing an old refresh token after a successful refresh instead of storing the newly returned one". The skill's workflow includes a step for defining token storage and refresh behavior.